Targeted prompting is the Claude API technique for raising the chance of parallel tool calls, that is, several tool calls delivered in one response. It applies to all Claude models, and the instruction can go in the system prompt or in a particular user message. Claude 4 and later models already call tools in parallel by default whenever a request benefits from multiple tools.